**How long does a Message Batch on the Claude API take? My test came back in well under an hour, so can I count on that?**

Your test was typical, because most Message Batches finish within an hour. That isn't a guarantee, though: a batch can take up to 24 hours. A Message Batch is a group of requests sent to Claude together at a lower price, and the longer possible wait is what you accept for that discount.

Choose a batch only when your app can wait for Claude's replies, and plan around the 24-hour figure. If the work can't wait, for example because someone is looking at a screen expecting an answer, send standard requests.